An operations director, looking at a backlog of forty invention disclosures, proposes letting the screening verdicts decide which ones get filed so the patent attorney can skip the review.

That is not the role of `/ip-legal:invention-intake`, a skill in the ip-legal plugin of Anthropic's claude-for-legal repository. One of its guardrails tells Claude to respect the routing set in the practice profile, the plugin's record of the company's IP practice. The screen is a triage step. The person who decides what to file is the attorney or agent responsible for patent prosecution, and the screen feeds that person without replacing them. For the director, the memos can sort the backlog into PURSUE, INVESTIGATE and DECLINE, with reasons and open questions attached. Each filing decision still belongs to the responsible attorney or agent.